**Why wait 6, 31, or 2 minutes?**

Those three numbers are default pauses in the procedure for replacing the sample server API key of self-hosted Claude Managed Agents. The pause begins once your clients and your own workers are stopped, and it lets sandboxes save memory store files. Kubernetes defaults to 6 minutes, or 31 on release 0.15.0 or earlier, while Docker Compose defaults to 2. If you changed the idle limit, add 1 minute to your own value, found in `sandbox.idleTimeout` on Kubernetes or in `CMA_SANDBOX_MAX_IDLE` in the running Compose release's `.env`.